To keep up with regulatory change, an in-house team can draw on three inputs: regulators' own newsletters, RSS feeds and official announcements; legal publications that analyze new developments; and industry association updates carrying sector-specific guidance. Two further habits put that information to use. One is a regulatory calendar holding upcoming deadlines, effective dates and compliance milestones. The other is briefing the legal team when a material development affects the organization's processing activities. Together these form the five-step monitoring approach in the compliance-check skill of Anthropic's Legal Productivity Plugin.